**Q: Which Trellis tools would Claude have for finding cases, court documents, rulings and verdicts?**

The Trellis plugin in the Claude marketplace lists eight tools for that material, all in its Search group, where each name starts with `Search-`. Cases have three: `Search-search_cases`, `Search-get_case` and `Search-get_case_complaints`. For documents there are `Search-search_documents` and `Search-get_document`. Rulings follow the same pairing, with `Search-search_rulings` and `Search-get_ruling`. Verdicts have a single tool in this group, `Search-search_verdicts`. Cases, documents and rulings thus each come with both search and get tools, while the Search group offers only a search tool for verdicts.